**Q: I was told that Claude Desktop's Windows auto sign-in for managed MCP servers only works with Entra ID or AD FS. We use a different identity provider. Are we out of luck?**

Not if your identity provider accepts the Windows sign-in. **Auto-connect** (`oauth.autoConnect`, Claude Desktop 20.10192.0 or later) works with such a provider too. Put the provider's address in the Local intranet zone on the Windows devices. If the provider passes the sign-in on to another host, enter that host in the server's **Additional redirect referrer hosts** field, where several hostnames are separated by spaces. The entry still has to be set to **Bring your own client** and have **Client ID**, **Scope**, and one of **Tenant ID**, a single **Authorization server** entry, or **Authorization URL** and **Token URL**.